**When the main conversation beats a subagent**

The main conversation in Claude Code is the better place for a task than a subagent (an assistant working in its own context window) in four cases:

- The task needs frequent back-and-forth or iterative refinement.
- Several phases, such as planning, implementation, and testing, share significant context.
- The change is quick and targeted.
- Latency matters, because a subagent that isn't a fork of the conversation starts fresh and may need time to gather context.